`AGENT_ID` and `ENV_ID` are the saved agent and environment IDs that Claude Managed Agents runtime code loads from config or env on every invocation of a conversational or Outcome agent. The Python SDK call that uses them has this shape:

```python
sessions.create(
    agent=AGENT_ID,
    environment_id=ENV_ID,
    async_tools={"type": "enabled"},
    resources=[...],
    vault_ids=[...],
)
```

The code then opens the event stream, sends the kickoff and loops. It stops on `session.status_terminated`, or on `session.status_idle` with any `stop_reason` other than `requires_action`.